**Inspecting the rules behind Claude Code's auto mode**

Auto mode in Claude Code relies on classifier rules, and there are two views of them. The built-in set comes out as JSON from `claude auto-mode defaults`, whereas the set with your own settings applied comes from `claude auto-mode config`. To see just the built-in rules whose labels begin with certain text, use `--label <prefix>`, which matches case-insensitively. On Claude Code v2.1.208 or later, this prints the rules with labels starting "Git Destructive":

```bash
claude auto-mode defaults --label 'Git Destructive'
```